The dim line in Claude Code's `/plugin` view, such as `1 mod active · first-mod`, doesn't count every mod in the session. Some of Claude Code's own features are mods too (plugins made of event handlers), and that `mods active` line omits them. These are the built-in mods. They are listed on the **Built-in** tab of `/plugin`, or on the **Installed** tab in versions earlier than v2.1.333.